**One analyst needs more room than the rest of her group. Claude Enterprise, usage-based billing. Options?**

Give her an individual spend limit. In Claude Enterprise this control sets a monthly limit for a single member, and it takes precedence over any group spend limit. A group spend limit assigns the same monthly amount to each member of a group, so raising it would change the limit for her colleagues too. An individual limit leaves the group's setting alone and changes only her amount.

Other caps remain in force. The organization spend limit still stops usage for everyone when it is reached, and if her group has a pooled group budget (one shared monthly amount), her usage counts against that as well. An Owner or Primary Owner can make the change.